**Decision guide: what to change in an old Claude API integration**

An aging Claude API integration can break over its model ID or over its request parameters. These questions sort out which edit applies.

**Does it name `claude-1.0`, `claude-1.1`, `claude-1.2` or `claude-1.3`?** Replace the ID with `claude-haiku-4-5-20251001`. That is the model Anthropic recommends in place of each retired Claude 1 version. A retired model is one that is no longer available, so requests to it fail.

**Does it name `claude-instant-1.0`, `claude-instant-1.1` or `claude-instant-1.2`?** The answer is again `claude-haiku-4-5-20251001`, the recommended replacement across the retired Claude Instant family.

**Does it send `temperature`, `top_p` or `top_k`?** Consider what you plan to upgrade, because a deprecated parameter can fail from either direction. A new model may refuse it, and a new API version may remove it for every model.

- *Upgrading the model only.* On API versions before `2026-10-21`, a non-default value for any of the three brings a 400 error from Claude 4.7 and later models and from Claude Mythos Preview.
- *Upgrading the API version.* Version `2026-10-21` has removed all three, and sending one returns a 400 error regardless of the model chosen.

**What takes the place of those three parameters?** Prompting does. Omit the fields from the request and describe the behavior you want in the prompt. A request without them meets neither of the two 400 conditions above, so this one edit covers a model upgrade and a move to `2026-10-21` alike.